Prompt chaining is a prompting technique for making Claude's output more consistent on complex tasks. A developer building on the Claude API breaks the large task down into smaller, consistent subtasks and writes a separate prompt for each of them. Every prompt in the chain then covers a single subtask, so no one request to Claude has to carry the entire job.